**Prompt review: moving a research assistant to Claude Opus 4.6**

A team submitted this system prompt fragment, written for an earlier model, for use with Claude Opus 4.6 on the Claude API:

```text
Be as thorough as possible.
Default to using the search tool.
If in doubt, use the search tool.
```

**Line 1.** Claude Opus 4.6 already does more upfront exploration than its predecessors, especially when the `effort` parameter is set high. That often helps the outcome, yet the model might chase multiple threads of research without being asked. Encouragement toward thoroughness needs tuning.

**Line 2.** A blanket default should become targeted guidance: "Use the search tool when it would enhance your understanding of the problem."

**Line 3.** Remove it. This kind of over-prompting makes Claude Opus 4.6 overtrigger the tool.

**What is missing.** In some cases this model thinks at length, which inflates thinking tokens and slows responses. If the team sees that, an explicit constraint on reasoning helps:

```text
When you're deciding how to approach a problem, choose an approach and commit to it.
Avoid revisiting decisions unless you encounter new information that directly
contradicts your reasoning. If you're weighing two approaches, pick one and see it
through. You can always course-correct later if the chosen approach fails.
```

**Request settings.** Lowering `effort` reduces overall thinking and token usage, and it is the fallback for aggressive tool use. It promises no particular token count, though. A hard ceiling comes from `max_tokens`, which limits thinking and response text together. Size it for both, and expect `stop_reason: "max_tokens"` when a response reaches it.